During testing of a shared Model Context Protocol (MCP) server, an engineer pastes a colleague's job ID into her own client and receives his results. The server checks only that the ID exists. SEP-1686 (Tasks, created 2025-10-20) addresses this with task isolation. Receivers, the parties that execute tasks, SHOULD scope task IDs to prevent unauthorized access. If sessions are supported, each task should be bound to the session that created it. If authentication is used, it should be bound to the authentication context. The receiver then SHOULD reject `tasks/get`, `tasks/list` or `tasks/result` requests for tasks from a different session or auth context. Her server needs that check on all three methods. The guidance was written for the experimental tasks feature of the `2025-11-25` specification and does not reflect later protocol changes.